The `renderTarget` is the virtual camera frame size in camera mode of the Zoom Apps Layers API, with a default of 1280x720. Camera mode measures coordinates in raw pixels based on it, while immersive mode, which controls the entire meeting view, uses CSS pixels as its coordinate space. The Zoom plugin's camera mode example reads the size from the `config` object returned by `zoomSdk.config` and falls back to the defaults:

```javascript
const rtWidth = config.media?.renderTarget?.width || 1280;
const rtHeight = config.media?.renderTarget?.height || 720;
```